**Q: How many sensitivity formulas does the dcf-model skill call for, and how is Claude supposed to write them all?**

Seventy-five. Anthropic's dcf-model skill (anthropics/financial-services repository) requires three 5×5 tables of 25 cells each, with a formula in every cell that recalculates the implied share price for its combination of assumptions. Claude is told to write them programmatically with openpyxl in a nested loop over row and column values, as in this pseudocode:

```python
for row_idx, wacc_value in enumerate(wacc_range):
    for col_idx, term_growth_value in enumerate(term_growth_range):
        # Build formula that uses wacc_value and term_growth_value
        formula = f"=<DCF recalc using {wacc_value} and {term_growth_value}>"
        ws.cell(row=start_row+row_idx, column=start_col+col_idx).value = formula
```

Skipping the step or leaving placeholder text is not allowed.